**I'd love to delete the HMAC code from our Inference hooks service. Only Anthropic's address blocks can reach it now, so anything arriving must be a real hook request, yes?**

No, keep that code. The blocks that Inference hooks requests come from, `160.79.104.0/21` and `153.61.216.0/21`, also carry other Anthropic egress traffic that is unrelated to Inference hooks. A source address in those blocks therefore doesn't prove that a request is a hook delivery.

What the allowlist gives your AI security server (the endpoint a Claude Enterprise organization configures to return verdicts) is a narrower exposure. Continue to check the HMAC-SHA256 value in the `webhook-signature` header, which is computed over the `webhook-id`, the `webhook-timestamp` and the raw body bytes.